# Decision guide: which Anthropic Go SDK version an admin tool needs

An organization's admin tooling written in Go can reach a feature through the Anthropic Go SDK (anthropic-sdk-go) once it uses a release that includes it. Find each need below and take the highest version that applies.

**Claude Code managed settings through the Admin API: 2.12.0.** That release, dated 2026-11-19, added them, and it also added the `sandbox_egress_restricted` error to the Admin API's plugin methods.

**External Storage: 2.14.0.** The 2026-11-23 release put External Storage in the Admin API as a beta. Webhook events for external storage failure and for recovery arrived with it.

**Google-managed data controls or compliance review records: 2.15.0.** On 2026-11-24 the SDK gained Google-managed data controls in two places, for Google Cloud projects and for user profiles. The same version supported compliance review cases, notices and items.

**Connectors, the IP allowlist or Claude Tag Bundle contents: 2.20.0.** The 2026-12-09 release added three Admin API resources: Connectors, Connector Requests and Connector Request Blocks. It supported two IP allowlist operations, reading and replacing, and it added the endpoints for Claude Tag Bundle repositories and plugins.

**Project tags and Project-level reporting: 2.21.0.** Dated 2026-12-10, this version supported Project tags in the Admin API. The usage and cost reports could now be filtered and grouped by claude.ai Project and by Project tag. Beta telemetry destinations gained `delivery_health.traces`.

For example, a tool that handles Claude Code managed settings and External Storage needs 2.14.0, and adding cost reports grouped by Project tag raises that to 2.21.0.